How much earlier reasoning does a wedding-planning agent throw away when its code tidies up long threads? Its developer has been guessing from answer quality, but the Claude API can report it directly.

On models with preserved thinking, such as Claude Haiku 5.5, an edit to an earlier turn invalidates every `thinking` block after it. Replaying a test slice with `drop_block` turns enforcement on, removes those blocks and lists them in the response's `input_transformations`. The request uses a beta header and goes to the target model:

```http
POST /v1/messages
anthropic-beta: thinking-binding-controls-2026-08-01

{"model": "<the target model>", "max_tokens": 4096,
 "thinking": {"type": "adaptive", "block_binding": {"prefix_mismatch_behavior": "drop_block"}},
 "system": ..., "tools": [...],
 "messages": [ ...the full history with thinking blocks replayed verbatim... ]}
```

`messages` has to carry the whole history, with each thinking block replayed verbatim.